**Finding out why a server can't use its storage**

An operator who has just configured storage for the Files API (in preview) on self-hosted Claude Managed Agents can learn the result from the server's log. A problem shows up as a line reading `the file store failed its check`, whose `error` field names what went wrong. Healthy storage yields `the file store works: the server wrote, read and deleted an object` instead. Both messages come from the file store test, a write, read, and delete cycle that each server performs at startup.